A protocol writer at a small device company needs to state when sites start and stop recording participants' health problems, and she suspects the drug-trial convention won't fit her product.

Section 8.3.4 in Anthropic's clinical-trial-protocol skill (healthcare plugin, anthropics/healthcare) sets out the options. Adverse event collection begins either at informed consent or at the first dose of the study intervention, and the protocol must specify which. Events after consent but before the first dose are captured as baseline conditions in the medical history.

For drugs, collection ends 30 days after the last dose. For devices it may extend to 90 days, 6 months or through the final visit, depending on device type and potential for late effects. Long-acting agents or biologics may also get a longer, specified period. Serious adverse events related to the intervention continue to be collected beyond the 30-day period.